**The AI botched the job I gave it and I can't tell why. What now?**

Break the job down into steps so you can troubleshoot where something went wrong. That is the key takeaway of the lesson "Break a workflow down into steps" in Claude Academy's AI Fluency for Scientists (beta) course. For each step, name four things: its inputs, its process, its outputs and how you would check it. Then work on one step at a time. If a request to turn measurements into a slide failed, for example, you might look at cleaning the data, running the statistics, making the figure and drafting the slide separately.